**Q: My baseline prompt on the Claude API already gets 96% on our eval. I want to iterate on it to push quality higher. Anything I should know before starting?**

Your eval has almost no difficulty headroom, which is the room between the baseline score and the ceiling. Once the baseline scores about 95% or higher, the eval cannot discriminate at the top, so it can't tell strong variants apart.

A hillclimb (repeatedly changing a prompt, model or configuration and keeping what scores better) on such an eval will mostly move cost or latency rather than quality. That can still be useful work, but tell everyone involved in advance that this is the likely outcome. Whenever results already exist, look at the spread of scores before you begin climbing.